Darnell teaches fifth grade, and his class reads across a spread of levels. He has started asking an AI tool for handouts, but he has no method for requesting versions that suit different readers, and no routine for deciding whether a draft is safe to hand out.

The Claude Academy course "AI Fluency for K-12 Educators" has a lesson for this, called "Creating high quality AI outputs in your teaching practice". It trains two skills. Description skills are used to guide AI in creating differentiated instructional materials, meaning materials adapted to a range of learners. Discernment skills are used to evaluate what the AI generates on three counts: accuracy, reading level, and alignment to the teacher's learning objectives. The first skill addresses Darnell's trouble with asking, and the second gives him the checks to run on each handout.